An IT administrator at a design agency, Marcus keeps an inventory of every add-on that staff connect to their AI tools. A designer has asked to add one that gives agents lasting recall, and Marcus needs the exact names of the tools it provides.

The request concerns MCP Memory, made by Mnemoverse and listed in the Claude marketplace. Mnemoverse presents it as hosted persistent memory for AI agents. The plugin provides 12 tools:

```
memory_write
memory_read
memory_list_recent
memory_feedback
memory_stats
memory_delete
memory_delete_domain
memory_create_room
memory_invite_to_room
memory_join_room
memory_list_rooms
vault_list
```

Marcus can copy these names into his inventory exactly as written. Eleven of the twelve begin with `memory_`, and `vault_list` is the only one that does not. A count of 12 confirms that his record of MCP Memory is complete.